Keeping the Zoom Video SDK out of server-side rendering (SSR) in a Next.js Pages Router app is done with a dynamic import in the example from the partner-built Zoom plugin for Claude, stored in Anthropic's knowledge-work-plugins repository. The video code lives in a separate component that is loaded with `dynamic(() => import('../components/Video'), { ssr: false })`, where `dynamic` is imported from `next/dynamic`. The result is assigned to `VideoComponent` and returned by `VideoPage`, the default export of `pages/video.tsx`.